Password protection is what Anthropic tells site owners to apply to confidential or private content on a website, so that only authorized users can access it. It is applicable to all content types. Protecting files with a password also prevents them from appearing in Claude outputs that rely on web search. The effect on content that is already showing up is not immediate: such content is eventually removed from the search results after the password is in place.